**Q: I assumed Claude Code only works with a paid API account. Which kinds of accounts can really log in?**

An API account is only one choice, and it is not the recommended one. Claude Code accepts these account types for login:

* **Claude Pro, Max, Ultra, Team, or Enterprise:** this is the recommended option.
* **Claude Console:** this gives API access with pre-paid credits.
* **Enterprise cloud providers:** these are Amazon Bedrock, Google Cloud's Agent Platform, and Microsoft Foundry.
* **A self-hosted Claude apps gateway:** this applies if your organization runs one, and you sign in with corporate SSO.

Someone with a Claude Pro plan, for instance, can log in with that subscription and complete authentication in the browser.